**Newbie here. When my service calls the Claude API, does each call count as an "access" that Access Transparency logs?**

Your own calls don't count. The access in the feature's name is human access by Anthropic personnel, recorded as `anthropic_access` activities. What your organization does falls outside its scope: your API calls, your admin actions and your Compliance API reads.

That activity is covered by the standard event types of the Compliance API Activity Feed, the same feed that carries Access Transparency events. Use the standard types to review what your organization did, and `anthropic_access` to review views of covered content by Anthropic employees.